When a Microsoft Foundry deployment's name doesn't match the model ID, the model ID has to be mapped so that self-hosted Claude Managed Agents can review sessions for risk. Claude Models on Google Cloud (Google managed) needs a different step: `publishers/anthropic/models/claude-haiku-5-5:structured_outputs` must be allowed in the organization policy `constraints/vertexai.allowedPartnerModelFeatures`. Both steps prepare the inference provider for risk detection, the feature that checks agent sessions and flags risky ones.